A typo sent an invitation for a museum audio-guide team's Anthropic organization to the wrong address. The developer needs to find that invitation among all the others and withdraw it.

Two Admin API calls in the Python SDK do the job. `client.organization.invites.list()` returns pending, accepted, and expired invites together, so the output is not limited to outstanding ones and the `status` field tells them apart. `client.organization.invites.delete` then deletes one invite by its ID, which starts with `invite_`.

```python
client = anthropic.Anthropic()

for invite in client.organization.invites.list(limit=10):
    print(f"{invite.id}: {invite.email} ({invite.status})")

deleted_invite = client.organization.invites.delete("invite_015gWxHNr6h6TdRPZTmuCGnn")
print(f"id: {deleted_invite.id}")
```

The delete call needs the invite ID rather than the email address, so the developer reads it from the listing first. The loop fetches more pages as needed, which means `limit=10` sets the page size and the stray invite shows up wherever it falls.